**`mcpTool`, `mcpTools` and `betaMemoryTool`: other definition fields**

`mcpTool`, `mcpTools` and `betaMemoryTool` are tool helpers in the Anthropic TypeScript SDK. Each one takes the other fields of its tool definition as the last argument of the call. That placement differs from `betaZodTool`, `betaStandardSchemaTool` and `betaTool`, where the additional fields are written in the same object as `name`, `inputSchema`, `description` and `run`.